**`grounding.py`, `fencing.py` and `memory.py` in the `shopping_agent` package**

`grounding.py` holds the policy, order and catalog grounding rules of the shopping agent in Anthropic's anthropics/commerce-agents repository, and those rules are there for the earlier models. Two other modules of the same package, `fencing.py` and `memory.py`, hold the `storefront_data` fence and the extraction prompt. The grounding lexicons are kept elsewhere, in `ShoppingAgentConfig`, which `config.py` defines.